**Claude voice mode troubleshooting: Claude stops responding**

Claude voice mode (beta) is the feature for two-way spoken conversations with Claude. If Claude stops responding in it, the user should check whether they have reached their usage limits, since voice conversations count toward the regular limits of the subscription plan. Leaving voice mode and re-entering it is another step to try, and so is making sure the internet connection is stable.